Subtitles for a film-festival streaming site are checked by an agent that runs on the company's own machines. The developer has one subtitle file per film in S3 and keeps looking for a setting that makes Anthropic attach it to the container.

With Claude Managed Agents (in beta on the Claude API and Claude Platform on AWS), a self-hosted sandbox is the container that the developer's own infrastructure launches for a session. Anthropic doesn't mount files or GitHub repositories into it. What the platform offers is the session's `metadata` field, where the developer records where the data lives, such as an S3 path or a commit SHA.

The subtitle service writes the S3 path into `metadata` when it creates the session. Its spawn script, the script that launches the sandbox, later retrieves the session, reads that path, and stages the file into the working directory before any tool runs.